**Q: Solo developer, everything I own is in one AWS account. Can I reach Anthropic's own platform from there, or only an AWS repackaging of the models?**

You can reach Anthropic's own platform. Claude Platform on AWS makes the full Anthropic platform accessible through your AWS account, including the Messages API, Agent Skills, code execution, and beta features, with some feature limitations.

It is a commercial integration for billing and access. AWS supplies three things: authentication (SigV4 or an API key), IAM-based access control, and billing through AWS Marketplace. The Claude models themselves run on Anthropic-managed infrastructure, and Anthropic operates the service. That is the contrast with Amazon Bedrock, where AWS operates the inference stack.